To learn which plugins would be left out completely when a marketplace synchronizes into claude.ai, validate it through the Plugins API (Claude Enterprise only, unavailable with HIPAA readiness enabled) and read the list of skipped plugins. Each skipped plugin appears once, under the `name` its `marketplace.json` entry declares. The reason is explained in `error`, while program logic should branch on the stable `error_code`. In the `PluginMarketplaceValidationReport`, this list is called `plugin_errors`.